**`SESSION-STATE-NOT-SAVED`**

This marker from `scheduled_review.py`, the Claude Cookbook's scheduled repository reviewer on the Python Claude Agent SDK, means that the review completed but its state could not be written, most often because the disk is full or read-only. The exit code is 1 and an alert is due. The findings printed above the marker are valid, so fix the disk and do not rerun the review. The line that follows predicts the next run: `SESSION-FILE-CLEARED` means it rebuilds cold, and `SESSION-FILE-STALE` means it will resume the previous session.